**Q: Which tools has OpusClip hooked up to Claude Code, and how?**

Six are named in Anthropic's case study: HubSpot, Mixpanel, Zoom, Linear, Clay, and n8n. OpusClip's revenue team connects them through MCP servers, the connectors that link Claude Code to outside tools. The Zoom one is custom: the team built it with Claude Code, and it automatically pulls all external call transcripts for the weekly revenue report. That report also draws on data from HubSpot and Linear, and feature requests that surface from calls are automatically mapped to Linear tickets.